One person who administers every Claude organization under a company's parent can trigger an immediate and irreversible change just by starting setup at admin.claude.com. The people able to start it are Primary Owners of Claude Enterprise or Team organizations and Admins of Console organizations, in any child organization under the parent. The process is enrollment in centralized management, a beta feature on Claude Enterprise plans, and there is no way to undo it once it completes.